An engineer building an internal code-review bot on Claude Managed Agents wants each incoming notification logged with the session and the workspace it belongs to. He is about to add a lookup table to work out the workspace, without having checked what the notification already carries.

For a session webhook such as `session.status_idled`, the nested `data` object holds five fields: `type`, `id`, `session_id`, `organization_id` and `workspace_id`.

```json
{
  "type": "session.status_idled",
  "id": "session_01XYZ...",
  "session_id": "session_01XYZ...",
  "organization_id": "8a3d2f1e-...",
  "workspace_id": "c7b0e4d9-..."
}
```

His log line can take `data.workspace_id` and `data.organization_id` straight from the payload. For the session he should use `data.session_id`, since `data.id` is deprecated. The object carries only the event type and IDs, so anything else about the session requires a fetch, which in the Python SDK is `client.beta.sessions.retrieve(data.session_id)`.